**Worked example: a locked spindle and the breakdown-diagnosis skill**

Suppose a technician reports that a machine has stopped and its spindle will not turn. The close-out note on an earlier work order for the same fault reads "ran off and restarted". This invented case shows what the breakdown-diagnosis skill in the Claude for Manufacturing plugin instructs Claude to do.

Claude is to read the sensor window before the failure, the maintenance history with its free-text close-out notes, the technician's photos and the manufacturer's troubleshooting tree.

The evidence is checked against six safety triggers. Two apply here: a seized or locked rotating part (the list names spindle, chuck, bar feeder and conveyor), and a fault cleared by restarting rather than fixed that is now repeating. The remaining four are a guard or interlock that is defeated, bypassed or failed; stored energy in springs, counterweights, a part under load or a raised axis; hydraulic or pneumatic pressure that must be bled before work; and an electrical fault such as a trip, a burnt smell, or exposed or damaged wiring. Any one trigger is enough for this setting:

```
safety_flagged: true
```

The field `safety_reason` then names what was triggered, with the evidence.

The diagnosis opens with a fixed line: "Follow your plant's lockout procedure before anyone works on this machine. This is not a safety assessment." That line would be there even if the flag were false, and nothing that sends a person to the machine may come above it.

Only afterwards come the ranked causes. Every candidate lists its evidence, cites the specific prior work orders behind it, states the expected fix, and names the cheapest discriminating test. What the technician receives is a draft to apply.